Priya runs product at a software company whose app is built on Claude. One of her customers asks whether it can use Anthropic's models through her app without its data being kept. She wants to know whether her company is able to offer that.

On December 17, 2026, Anthropic announced in the Claude changelog that companies building products on Claude could offer their eligible customers zero data retention (ZDR) with Enterprise Frontier Safeguards (EFS). The offering was available that day in beta. Two conditions apply to Priya's case. The offer covers eligible customers, so she can't promise it to every account, and her own company must be eligible to offer it. Anthropic said eligible companies would be notified with instructions on how to get started.